# Five beliefs about async tools security, corrected

Async tools on the Claude Messages API let an application answer a slow call with `status: "running"` and send the outcome later. The corrections below are written for a team running an agent on `claude-opus-5-6`.

**"Prompt injection is only a problem once calls go async."** Any tool can be a channel for it. Async calls add to the odds that fake text passes as a result, because the real result may show up long after the call.

**"The API rejects text that imitates a pending result."** It can't prevent this. While a call runs, text inside some other tool's output can resemble that call's result, and Claude sometimes treats it as the real one.

**"We send results only in `tool_result` blocks, so `user` messages can't be confused with them."** Claude sometimes reads outside text in a `user` message, such as a pasted log or a relayed note, as the running call's result anyway. When your application relays such text, have code label its origin, avoid sending it as a `user` message by itself, and don't let a risky step hinge on how Claude reads it.

**"A new `user` message means the person responded."** Not always. After Claude ends its turn, your application may send a `user` message that carries nothing except late results. The user didn't write it, so it can't authorize a risky call in the response that follows.

**"Sanitizing the text solves it."** Three habits help: regard all tool output as untrusted, say where third-party text came from, and escape angle brackets in that text (except text that Claude must see exactly, such as source code that it edits). They shrink the risk and leave some of it in place.